A warehouse robotics company runs three identity providers. One publishes standard OIDC metadata, one has only a known address for its key set, and one sits on an internal network that the public internet cannot reach. The developer wants workloads under all three to use Claude.

In Claude Platform's Workload Identity Federation (WIF), each provider is registered as a federation issuer through the Admin API. The issuer's `jwks` field tells Anthropic how to get the signing keys, and there is a value for each case:

- `{"type": "discovery"}` fits the provider that serves `/.well-known/openid-configuration` at its issuer URL.
- `{"type": "explicit_url", "url": "..."}` points directly at a JWKS endpoint, which suits the second provider.
- `{"type": "inline", "keys": [...]}` uploads the key set, for the provider that is not reachable from the public internet.